**What others see when you answer Claude's private offer**

Accepting an offer that Claude Tag showed only to you in a Slack thread makes it public: everyone in the thread gets a message saying you accepted, with the offer quoted, and Claude begins the work there as your request. Declining produces no post from Claude. Either way the card, called a private suggestion, goes away. Acceptance is the **Yes, do it** button, and declining is **No thanks**.